**Two payloads of a mid-conversation system message**

Mid-conversation system messages have the role `{"role": "system"}` and are appended to a conversation on Claude models that support them (Claude Sonnet 5 does not). One can carry a new instruction, sent as its text. One can also carry a tool definition inside a `tool_addition` block, which requires the `inline-tools-2026-09-15` beta header and a platform that accepts it, and can still cause a cache miss in some cases. Either way, the original tools and top-level system prompt go untouched, so the prefix stored by prompt caching still matches.